An administrator at a design agency believes that public links to work made in Claude are switched off. Then a client mentions opening one yesterday, and he wonders whether the switch failed.

He can read the enforced state from the Compliance API with `GET /v1/compliance/organizations/{organization_id}/settings`. Two flags matter, and each has an exception.

`artifact_publishing_enabled` (admin setting "Artifacts") tells whether members can create, edit and share artifacts. When it is false, some existing artifacts and links still work.

`artifact_external_sharing_enabled` (admin setting "External sharing") tells whether members can share artifacts by public link. When it is false, an admin can still allow a public link for a single artifact.

A false value on either flag is therefore no proof that every link is dead; the client's link may be an existing one or an individually allowed one.